# Four mistaken beliefs about Claude's computer use tool

The computer use tool (`computer_toolset_20260801`) lets Claude act on a desktop through member tools such as `screenshot`, `left_click` and `type`. Newcomers often arrive with these assumptions.

**"The screenshots come from a physical monitor."** The display in a computer use environment is virtual. An X11 display server running on Xvfb draws the desktop interface; Claude receives it as screenshots and controls it with mouse and keyboard actions.

**"The environment is a bare screen with nothing to run."** It is a lightweight Linux desktop with the Mutter window manager and the Tint2 panel, chosen to present a consistent graphical interface. Preinstalled applications, including Firefox, LibreOffice, text editors and file managers, are there for Claude to complete tasks with.

**"Every batch ends with a screenshot."** A batch action is a group of tool calls returned in one response and run in order. With this toolset, on models such as `claude-opus-5-6`, Claude typically makes `screenshot` the final call so that it can observe the outcome before choosing what comes next. Some batches end differently. A developer who wants the screenshot every time can ask for it in the system prompt.

**"The program should run until Claude says it is done, however long that takes."** The agent loop, which executes Claude's requests and returns the results, has two ways out. One is a response that requests no tools, the sign of a completed task. The other is a maximum number of iterations. That cap is a safeguard, because a loop that never terminates could lead to unexpected API costs.